`phone_call_log:write` and `phone_call_log:write:admin` are two Zoom classic OAuth scopes with identical API lists. The first is described as "View and manage your call log information" and the second as "View and manage all users' call log information." According to the classic OAuth scopes reference in the Zoom plugin (anthropics/knowledge-work-plugins), each is associated with the same two APIs: Delete a user's call log and Delete a user's call history.